**What should I expect to find in `narrative.md` after `/claude-api hillclimb` finishes?**

`/claude-api hillclimb` iteratively improves a Claude-powered app against a fixed eval, and it rewrites `narrative.md` one last time when the loop ends. The final status table stays at the top of the file. Below it comes an executive summary in four parts, under these names:

1. **Recommended change**
2. **Versus baseline**
3. **Why trust this**
4. **What else was tried**

So the file reads as status first, summary second. If you want to dig into individual eval cases, open `report.html`, which is regenerated after this final rewrite and is the place for per-case detail.